After reading that invisible characters get rejected, a developer at a catering business flattens the Slack assistant's guidance into one long line, stripping every tab and line break. His nightly job also resends the stored text unchanged, and he worries that an odd character already in it will start failing.

Neither precaution nor worry is needed. In the Claude Tag API (beta, Claude Enterprise organizations only), this guidance is a Bundle's `instructions`, sent to Update Bundle. The API refuses text that holds hidden characters or has no visible character, but tabs, line feeds and carriage returns don't count as hidden. Multi-line, indented instructions can keep their layout.

For the nightly job, the API skips both the visible-character check and the hidden-character check when the text is identical to the stored instructions. Once he edits the text, those checks apply.